**A role appeared in our Claude Enterprise settings that says "Granted by Anthropic and managed centrally. These grants are read-only." If I can't edit it, do I have to build my own copy?**

No, use that role as it is. The message means Anthropic created the role for a program, also called a grant, that it issued to your organization. You can't change which grants the role has, but you can assign your groups to it, and that is how members of those groups get access to the program.

Claude Enterprise programs come in two patterns. For some, Anthropic creates the role and you only assign groups. For others, you add the grant to a role of your own.